A developer of a recipe assistant wants to stop reprocessing a large cookbook on every Claude API request. Some users fire off questions within a couple of minutes, while others return half an hour later, between cooking steps. She needs to know how long to keep the stored text and when it pays off.

Prompt caching, which reuses already processed prompt content, offers two durations:

| Write | Price | Saves money after |
| --- | --- | --- |
| 5-minute cache | 1.25x base input price | one read |
| 1-hour cache | 2x base input price | two reads |

On Claude Sonnet 5.6, with base input at $2 per million tokens, those writes cost $2.50 and $4 per million tokens. The 5-minute cache suits the rapid questions, since a single read covers the premium. The 1-hour cache stays valid across the longer gaps but needs two reads to come out ahead.